Each Monday, a staffer at a watershed-conservation nonprofit opens a laptop and starts an agent by hand so that it can look for new grant announcements. When she is on leave, nobody does it.

If the agent lives on Claude Managed Agents (beta), a scheduled deployment removes the manual step. A deployment runs an agent on a recurring cron schedule, and every firing creates a session, so each Monday's search becomes its own session.

The developer creates the deployment with the CreateDeployment operation, `POST /v1/deployments`. Its ID begins with `depl_`. A raw HTTP request needs an API key, an `anthropic-version` header and the beta header:

```
anthropic-beta: managed-agents-2026-04-01
```

The matching method in the Python and TypeScript SDKs is `client.beta.deployments.create`, which adds the beta header automatically.